Concepts and concept schemes in Contentful each have a create tool and a delete tool that can be made available to AI clients. On the create side are `create_concept` and `create_concept_scheme`, and on the delete side are `delete_concept` and `delete_concept_scheme`. The Claude marketplace page that names these four tools is the listing for the Contentful MCP plugin.